**How a user's text appears in a thread's events**

When a user's question shows up on a Managed Agents thread stream in the Claude API (beta), the words sit in a `text` block inside the `content` array:

```json
{
  "id": "sevt_011CZkZGPp1iBcp4kaQSihUm",
  "content": [
    {
      "text": "Where is my order #1234?",
      "type": "text"
    }
  ],
  "type": "user.message",
  "processed_at": "2026-03-15T10:00:00Z"
}
```

Beside the content are an identifier with the `sevt_` prefix and a timestamp in `processed_at`. The top-level `type` marks this sample from Stream Session Thread Events as a `user.message` event.